ADC, short for Application Default Credentials, supplies the access token for the SDK client of Claude Models on Google Cloud (Anthropic managed). Every credential source ADC supports is accepted:

* `gcloud auth application-default login` for local development
* The service account attached to a workload on Google Cloud, such as Compute Engine, GKE, or Cloud Run, which the client uses automatically
* A service account key file, with its path in `GOOGLE_APPLICATION_CREDENTIALS`
* Workload Identity Federation and service account impersonation, configured as for any Google Cloud API